**Q: I'm worried that forcing tool use makes Claude run my customer lookup before it has a username. What happens when the info is missing?**

In the SMS chatbot of the Claude Cookbook "Tool choice" notebook (published May 15, 2024), `claude-haiku-5-5` asked first. The bot uses the Claude API's `tool_choice={"type": "any"}`, which requires a tool call but lets Claude choose the tool, plus a system prompt telling Claude to wait for a username.

Given "I need help looking up an order", Claude Haiku 5.5 called `send_text_to_user`, the texting tool, to request the username. Given "I need help looking up an order. My username is jenny76", it called the lookup tool `get_customer_info` instead.

Note that Claude Opus 5.5, Claude Sonnet 5.5, and Claude Fable 5.1 reject `any` with a 400.